**`/doctor` and `CLAUDE.md` files**

Part of Claude Code's `/doctor` setup checkup is devoted to `CLAUDE.md` files. It looks at local `CLAUDE.md` files that duplicate checked-in ones, and at checked-in `CLAUDE.md` content that Claude could derive from the codebase. For the always-loaded guidance that remains, Claude offers a migration into skills and nested `CLAUDE.md` files that load on demand. Findings come first, and Claude asks for confirmation before changing anything.